Dele sells refurbished camera lenses. A buyer has typed a street address that looks slightly wrong, and Dele wants to check it, see what each delivery company would charge right now, pay for postage, and follow the parcel until it arrives.

The Shippo connector for Claude covers each of those steps. Shippo is multi-carrier shipping software that connects to USPS, UPS, FedEx, DHL, and 40+ more carriers. Through the connector, Claude can validate and standardize the buyer's address, compare real-time rates across carriers, create the shipment, and buy the label. Once the lens is on its way, the same connector tracks the package. It can also refund labels, which is the action Dele would look to if the buyer canceled after postage was bought. All of this runs against Dele's own Shippo account.